**Reviewing a pull request that adds `betas=["compact-2026-09-04"]` to a Python SDK call. Why does a feature need a special flag at all?**

Because the feature hasn't joined the standard Claude API yet. Beta headers are how developers get access to experimental features and new model capabilities ahead of that point, and `compact-2026-09-04` is one of them. It's required for compaction and preserved thinking, where the API summarizes older messages and thinking blocks in the turns kept afterward can stay valid on select models.

If the code also sets `thinking.block_binding.prefix_mismatch_behavior`, which chooses between a 400 error and dropping a failed thinking block, it needs a second beta header. Both go to `client.beta.messages.create` as `betas=BETAS`:

```python
BETAS = ["compact-2026-09-04", "thinking-binding-controls-2026-08-01"]
```